Pointing a Rust client for the Claude API at a different address, such as `https://gateway.example.com`, is done while the client is being built. The same goes for supplying an API key in code with `.api_key("my-anthropic-api-key")`.

```rust
let client = ClientBuilder::from_env()
    .base_url("https://gateway.example.com")
    .build()?;
```

Settings are chained one after another, and `.build()?` ends the chain. In the Anthropic Rust SDK (beta), this route replaces `Client::from_env()` and begins with `ClientBuilder::from_env()`.